The usage chart for a museum's exhibit-writing agent has a bar for "asked the second model," and it always shows zero. The developer counts tool calls and outgoing messages, expecting a request for guidance to be one or the other.

In Claude Managed Agents (beta), the second model is an advisor, which the session's primary thread consults mid-turn. A consultation emits no `agent.tool_use` event and no `agent.thread_message_sent` event, so a counter built on those two types never moves, however often the agent consults.

Other events do mark a consultation. Each one runs as a platform-spawned thread, which shows up as `session.thread_created` with `agent_name` set to `anthropic.advisor`. The advice reaches the primary thread as `agent.thread_message_received` with `from_agent_name` set to `anthropic.advisor`. The chart can count the first event for consultations started and the second for advice delivered.